**I'm new to this and belong to more than one team. Does the Optilogic integration for Claude have anything for accounts or teams?**

It does. The Claude Marketplace listing for Optilogic, a platform for supply chain design and decision intelligence, includes four tools in this area. One concerns the account and is named `get_account`. The other three concern teams: `list_teams`, `list_team_members` and `switch_team`. Going by the names, they retrieve the account, list teams, list the members of a team and change from one team to another. For someone who belongs to several teams, `list_teams` and `switch_team` are the two whose names match that situation most directly.